**Q: Am I right that, in the anthropics/healthcare clinical-trial-protocol template, the primary endpoint is what decides whether a trial met its objective?**

Yes. The NIH/FDA clinical protocol template shipped with the clinical-trial-protocol skill calls the primary endpoint the basis for concluding that the study met its objective, and glosses this as "the study wins." For that reason the template asks writers to specify the primary endpoint clearly and to define its importance and its role in the analysis and interpretation of study results. An endpoint here means a specific measurement or observation that assesses the effect of the study intervention. The template adds that Phase 2 and 3 trials often include primary objectives, and therefore primary endpoints, to demonstrate effectiveness.